# Matching exercise: which Claude Code scheduling feature and trigger fits?

Claude Code cloud scheduled tasks (research preview; Pro, Max, Ultra, Team, and Enterprise plans) are saved configurations started by a Schedule, API, or GitHub trigger. Read each need, then compare your choice with the answer.

**Need 1.** "New issues pile up unlabeled, and we want a tidy queue each morning."
*Answer:* a schedule trigger every weeknight, with the issue tracker added as a connector. The task labels issues opened since the last run, assigns owners by the code area referenced, and posts a Slack summary.

**Need 2.** "Every new pull request should be checked against our own checklist."
*Answer:* a GitHub trigger on `pull_request.opened`. The task writes inline comments for security, performance, and style problems, plus one summary comment.

**Need 3.** "Our documentation falls behind when APIs change."
*Answer:* a weekly schedule trigger. The task goes through PRs merged since its previous run, flags pages that mention changed APIs, and opens update PRs in the docs repository for an editor's review.

**Need 4.** "We maintain the same SDK in two languages and re-implement each change by hand."
*Answer:* a GitHub trigger on `pull_request.closed`, filtered to merged PRs in one SDK repository. The task carries the change over to the parallel SDK and opens a matching PR, so the libraries stay in step.

**Need 5.** "I want the scheduled work to run on my own computer."
*Answer:* a cloud scheduled task is the wrong tool, since it runs in the cloud. Desktop scheduled tasks and the `/loop` command are the two Claude Code features that schedule work on your machine.